An organization using company-account sign-in for its LLM gateway can have Claude Code state which gateway an access token is meant for. That statement travels as an RFC 8707 resource indicator. The administrator supplies it as a string in the `resource` field, inside the `inferenceIdpOidc` object in managed settings, a key that Claude Code supports from v2.1.347 onward.